**6 GB free, and about 2.5 GB held until a restart**

About 2.5 GB of disk space that doesn't come back after an update on a Linux device can be explained by Claude Desktop having been open during the update. That space stays occupied until someone restarts the app. It is part of the 6 GB that administrators should keep free on every device when they update the offline package of Claude Desktop on third-party (3P).